**Polling for a "paused" batch that never appears**

*I turned on Resumable Messages for a Claude Message Batch and wrote a watcher that waits for the batch to pause so I can unpause it. It never triggers. What did I miss?*

Your watcher is looking at the wrong level. In the Message Batches API, a Resumable Messages (beta) pause belongs to one request: that request stops before Claude finishes its turn, while the batch itself never pauses. Wait for the batch to end instead, then go through its results. Any request that paused can be continued in a later batch by sending back its resumption token, which you find under `stop_details.resumption` in the message of a `succeeded` result when `type` is `available`.